Reading about how Claude will reach a museum's private collections MCP (Model Context Protocol) server, a developer stops at the words "plaintext WebSocket stream". He asks whether the company carrying the traffic could read the calls, and considers encrypting each payload by hand.

MCP tunnels on Claude Platform (research preview, access by request) handle this with inner TLS. It is a second TLS handshake, carried inside the tunnel's plaintext WebSocket stream, between Anthropic's back end and the proxy, the routing container that the museum runs in its own network.

During the handshake the proxy presents a server certificate signed by a CA (certificate authority) that the museum registered on the tunnel. Only the museum holds the private key, so the transport provider cannot read request or response payloads. His part is to get a CA registered on the tunnel and its signed certificate supplied to the proxy.